# Reference card: four refusals of a delete in the Claude Compliance API

All four responses below share status 403 and type `permission_error`, yet only the first concerns scopes. The others can arise on `DELETE /v1/compliance/apps/projects/{project_id}` for a project in the new projects experience, and on `DELETE /v1/compliance/apps/chats/files/{claude_file_id}` for a file in such a project.

| How to recognize it | Meaning | Action |
| --- | --- | --- |
| Message has `Needed: ['delete:compliance_user_data']` | The Compliance Access Key lacks the delete scope. | Create a new key with that scope. |
| Code `organization_requires_own_api_key` | Only a key created in the project's organization may delete this kind of project. Nothing was deleted. | Resend with a Compliance Access Key covering only that organization. |
| Code `organization_compliance_restricted` | An organization within the key's reach disallows deleting this kind of project through the Compliance API. | Do not retry. Contact your Anthropic representative if the content must be deleted. |
| No code, message begins `Your API key can delete this kind of` | The key deletes only in its own organization, and the project is held elsewhere. | Resend with a key covering only the project's organization. |

**Notes**

- The code arrives in `error.details.error_code`. Both codes reflect an organization's compliance settings, so adding scopes does not clear them.
- Project and file deletes phrase their messages differently, which makes the code the dependable identifier.
- Rows three and four can be returned after an earlier call has already deleted the project.
- `delete:compliance_user_data` governs `DELETE` on chats, files, projects and code artifacts. It is kept apart from `read:compliance_user_data` so that read-only audit keys have no power to delete.